**Writing the spec for an insurance-photo feature that calls Claude's Messages API through Amazon Bedrock. What image rules belong in it?**

Put three rules in the spec:

1. **Source type.** Each `image` content block must carry base64-encoded data in the request body. URL sources and Files API `file_id` sources aren't available on Amazon Bedrock.
2. **Size per image.** The ceiling is 5 MB, counted on the base64-encoded form of the image.
3. **Size per request.** Amazon Bedrock allows a lower total request size, so a claim with many photos has to fit that limit as a whole even when each photo is under 5 MB.

Model choice needs no rule of its own, because vision is available for all Claude models in the Messages API on Amazon Bedrock.